**Q: I'm new to OAuth. Zoom's token request came back with 4705, "Grant type is not supported from token endpoint." What am I supposed to send?**

The grant type is the value that says which kind of OAuth token request is being made, and 4705 means Zoom's token endpoint does not support the one you sent. The OAuth error reference in the Zoom plugin, a partner-built Claude plugin for Zoom integrations, says to use a valid grant type against this endpoint:

```
https://zoom.us/oauth/token
```

Its examples of valid grant types are:

```
authorization_code
refresh_token
account_credentials
client_credentials
urn:ietf:params:oauth:grant-type:device_code
```

A grant type that is absent altogether produces a different code, 4706, with the message "Missing grant type."